The exam-forecast skill of the law-student plugin in Anthropic's claude-for-legal repository analyzes past exams from the same professor and forecasts the upcoming one. It is invoked as `/law-student:exam-forecast [class]`. The skill has its own confidence marker, `[UNCERTAIN — framing]`, which notes that a forecast is a weighting for study time and not a prediction of what the exam will contain.